A saved API key in Claude Science, Claude's set of science plugins, is your own key for a site that a plugin uses. Anthropic stores that key securely. The key is added only to requests that your plugins are allowed to make to the site it belongs to, so it is not attached to any other request.